Rosa maintains a calendar connector that is published in the Claude connector directory as a remote MCP server. On Monday she hears of failures and wants to know whether they began yesterday or have been building for weeks.

The error breakdown in the developer portal at claude.ai/directory/manage answers this. Its table has 1-day, 7-day, and 30-day windows. For each window it gives total calls, the overall error rate, tool error rates versus request error rates, HTTP 4xx and 5xx rates, and the top error types. A request error is a failure such as a 5xx response or a timeout, while a tool error is one the tool returns in its own result.

Rosa compares the 1-day figures with the 30-day ones. The metrics are in beta, are computed daily, can lag by up to 24 hours, and omit windows with fewer than 5 calls.